"Covers" is the Claude Approvals term for a policy rule that meets three conditions for a file changed in a pull request. The rule matches the file, meaning `paths` includes it and no `"!"` item removes it. The rule's `mode` is `enforce`. And the rule has a `verdict`. The `if` condition normally plays no part: a rule covers the file whether the condition is true or false. The one exception is a condition that excludes the repository's visibility, in which case the rule doesn't cover the file.